**Where a skill's instructions are written**

Once an Agent Skill activates, the agent needs steps to carry out, such as running a terminal command to produce a random number for a dice roll. An author writes those steps in the skill's `SKILL.md` file, after the closing `---` line of the frontmatter that holds `name` and `description`. This lower part of the file is called the body, and it is what the agent follows upon activation.